**Why a browser UI needs a bridge to the Claude Agent SDK**

A web page that shows Claude's clarifying questions is separate from the place where the agent runs. The reason is process architecture: the Claude CLI is launched as a subprocess by the Claude Agent SDK, which puts the TypeScript `query()` call and its `canUseTool` tool-interception callback on the server side. Something has to relay messages between that server and the page. Anthropic's branding-assistant sample solves it with a WebSocket connection between its Node.js server and React app. That sample is the AskUserQuestion HTML previews demo, in the `anthropics/claude-agent-sdk-demos` repository.